Theo has a Claude Code job that runs in the cloud on a schedule and drafts a plan for the week's dependency updates. He wrote a script in his own settings that fires after a tool finishes and swaps in a reworded plan. Since an update, the run carries on with the plan unswapped.

His script is a `PostToolUse` hook, and the tool result it targeted belongs to `ExitPlanMode`, whose result contains the plan. Claude Code 2.1.323 (November 12, 2026) changed cloud scheduled tasks so that a `PostToolUse` hook from the user's own settings can no longer replace the plan in `ExitPlanMode`'s result.

Debugging the script won't help, because the replacement is no longer permitted there. Theo drops the swap and states in the task's instructions how he wants the plan worded. The change was reported for cloud scheduled tasks and hooks from a user's own settings.